Optional failover between providers is available to organizations whose Claude Code inference may go to Amazon Bedrock, Google Cloud, or the Claude API. A single self-hosted component keeps the upstream credential and directs the inference traffic to one of those providers. Anthropic lists this function under the heading of routing in its description of the Claude apps gateway.